**Q: My app uses the TypeScript Agent SDK and sometimes loses its connection. After I reattach to the session, permission prompts that were pending never show up again. How do I get them back?**

Call `reinitialize()` on the `Query` object once you have reattached. It sends the `initialize` control request to the running Claude Code CLI again and returns a fresh result rather than the cached one from the first connection. It is meant for transport gaps like yours: pending permission requests reach your `canUseTool` callback again afterward.

```typescript
const fresh = await q.reinitialize();
```

Make that callback idempotent per request ID. If you already answered a request but the response was lost, the same request is dispatched a second time. The method requires Claude Code v2.1.195 or later.